# Decision guide: matching a chat interface need to an Agent SDK feature

A chat front end built on the Claude Agent SDK for TypeScript raises recurring questions. Each need below maps to one feature and to the version that introduced it.

| The interface needs to | Use | Added in |
|---|---|---|
| Give a conversation an ID that the app chose | `sessionId` option | 0.2.33 |
| Suggest what the user might type next | `promptSuggestion()` on `Query` | 0.2.47 |
| Decide which effort and thinking controls to show | `supportsEffort`, `supportedEffortLevels`, `supportsAdaptiveThinking` in model info | 0.2.49 |
| Decide whether to offer fast mode | `supportsFastMode` on `ModelInfo` | 0.2.69 |
| Set the format of question previews | `toolConfig.askUserQuestion.previewFormat` | 0.2.69 |
| Display the model and effort actually in use | `applied` section of `getSettings()` | 0.2.72 |
| Withdraw a message that is still waiting | `cancel_async_message` control subtype | 0.2.76 |

Several rows carry conditions. The `sessionId` value is a custom UUID that replaces the auto-generated one. Prompt suggestions are based on the current conversation context. Cancellation identifies a queued user message by its UUID and drops it before execution, so it applies to messages that have not yet run.

Two rows are easy to confuse. The capability fields describe what a model supports, whereas `applied` reports the runtime-resolved `model` and `effort` values. Build a picker from the former and a status line from the latter.

For previews, choose `'markdown'` or `'html'` according to what the interface renders. The setting governs the `preview` field on AskUserQuestion tool options, and 0.2.69 exposed that field and the `annotations` output in the public SDK types.